**Q: "Tea sampler" and "hand warmers" are nice ideas, but I need real products with prices. How should I ask Claude?**

Ask Claude to search the web for products, and spell out your criteria. That moves you from general gift ideas to specific items with prices and availability. Name the items, a price ceiling, a quality bar and how you want to get them. For example:

"For the loose leaf tea sampler and the rechargeable hand warmers on my wife's list, can you search the web to find specific products under $25 that have good reviews? I'd prefer options I can pick up at stores near me this week, but show me online options too in case I need to order."